An operations analyst needs two charts for a monthly review. The numbers for the first already sit in a table on slide six. The numbers for the second aren't in the deck at all. He also expects his director to want different colors after seeing a draft.

Claude for PowerPoint handles both cases, as it generates native PowerPoint charts from data already in the deck or from data the user describes. For the first chart, he asks Claude to work from the table; for the second, he describes the figures in the chat. Because the charts are native, they stay editable directly in PowerPoint. When the director's feedback arrives, he can reposition elements, adjust colors, or restyle the labels himself.